Under WSL 2, every folder on a Windows drive such as `/mnt/c` (a 9p mount) looks writable to Linux, although the Windows ACL actually decides, so trying is the only way to know. For that reason the mount point for a not-yet-existing denied path is made at wrap time, not by bubblewrap at run time, and persists until `cleanupAfterCommand()` or `reset()`, whether or not the command runs. Where only subfolders are accepted (`C:\`), an empty directory covers a file deny. Anthropic Sandbox Runtime (srt) does this for `denyWrite` there alone.